Grant applications take weeks to draft, and a nonprofit-software company wants its writing assistant to boil the discussion down each time a proposal section is approved. The company insists on an Opus model and buys access through Microsoft Foundry.

The feature that fits is on-demand compaction, in beta on the Messages API. The application sends the conversation with `"compaction": {"type": "summarize"}` and the `compact-2026-09-04` beta header, and it receives one `compaction` block that replaces the summarized messages.

Which Opus models qualify depends on the host:

| Offering | Opus models listed |
| --- | --- |
| Microsoft Foundry (hosted on Azure) | Claude Opus 5.5, Claude Opus 5, Claude Opus 4.8 |
| Microsoft Foundry (hosted on Anthropic) | Those three, plus Claude Opus 5.6, Claude Opus 4.7 and Claude Opus 4.6 |

If the company wants Claude Opus 5.6 with this feature on Foundry, it needs the Anthropic-hosted offering.